**Signing in when the browser is on another machine**

Running the MCP Inspector CLI or TUI on one machine and the browser on another creates a gap, because the OAuth callback listens only on a loopback host and cannot be moved to a non-loopback one. Forwarding the callback port to the machine with the browser closes that gap. The alternative is finishing the login in a web Inspector, and the command for forwarding the web Inspector's ports appears as `portForwardCmd` in the output of `--print-handoff`.